To get a privacy policy that reflects the services a site actually uses, a user first has to identify them. One route is to pick them from a catalog of thousands of services. Another is to scan the live site for trackers and third-party services and afterwards add the findings to the policy. Both routes feed iubenda's privacy policy generator, as described in the Claude marketplace listing for the plugin "iubenda: Privacy policy & cookie banner", where the scanning feature is called the cookie scanner.